**Q: I assumed I could just write `system=system_prompt` with a plain Python string when calling Claude through Amazon Bedrock's `converse`. Is that the right format?**

No. The `system` parameter of the Amazon Bedrock `converse` call expects a list of dictionaries with `"text"` keys. Take the string that holds your system prompt (the instructions that give Claude its role), put it in a dictionary under `"text"`, and put that dictionary in a list:

```python
response = client.converse(
    modelId=model_id, 
    messages=messages, 
    system=[{"text": system_prompt}]
)
```

In this Python example, `client` is the Amazon Bedrock client, `model_id` identifies the Claude model, `messages` is the conversation and `system_prompt` is your string. Even a single prompt goes in as a one-item list.